**An environment credential riding along with a hand-set header in C#**

On a machine where `ANTHROPIC_API_KEY` or `ANTHROPIC_AUTH_TOKEN` is set, a C# client that adds its own `X-Api-Key` header could send the environment's credential too. This comes up with version 13 of the `Anthropic` package, for Claude API version `2026-10-21`, when a gateway still reads `X-Api-Key` while the SDK uses `Authorization`. Clearing both credential properties prevents the extra credential, and the key itself goes into `ExtraHeaders` on `ClientOptions`:

```csharp
AnthropicClient client = new(
    new ClientOptions
    {
        ApiKey = null,
        AuthToken = null,
        ExtraHeaders = new Dictionary<string, string> { ["X-Api-Key"] = apiKey },
    }
);
```